**The `anthropic-version` header and a curl call to List RBAC Roles**

`anthropic-version` is an optional string header accepted by the Claude API endpoint List RBAC Roles, which is available to Claude Enterprise organizations only. The curl command below sends it with the value `2026-10-21`, and passes the API key from the `ANTHROPIC_API_KEY` environment variable as a bearer token in the `Authorization` header.

```bash
curl https://api.anthropic.com/v1/organizations/rbac_roles \
    -H 'anthropic-version: 2026-10-21' \
    -H "Authorization: Bearer $ANTHROPIC_API_KEY"
```